Higher `effort` settings bring out Claude Opus 4.6's tendency to explore up front more than earlier models do. That work often improves the final result, but it can also mean unprompted context gathering, multiple research threads, inflated thinking tokens, and slower responses. Lower `effort`, or constrain the reasoning with a prompt:

```text
When you're deciding how to approach a problem, choose an approach and commit to it.
Avoid revisiting decisions unless you encounter new information that directly
contradicts your reasoning. If you're weighing two approaches, pick one and see it
through. You can always course-correct later if the chosen approach fails.
```